Channel first, workspace second, organization last: this is the sequence in which Claude Tag looks through credentials and domain entries when Claude makes a request from a Slack channel. Entries set on the channel are therefore examined ahead of the broader ones, and priority decides the order among entries at the same level. Agent Proxy, the layer that injects credentials outside Claude's sandbox, performs this check.